Looking up records once activity has taken place is the job of Anthropic's Compliance API, and that timing means it does not stand between a prompt and inference. Real-time denial works differently. Your organization operates an AI security server, each governed prompt reaches that server before inference, and the server is able to deny it on the spot. The feature that provides this inline step is called inference hooks.